**Q: The approval prompts for my custom connector's tools are slowing me down. Any reason not to hit "Allow always" on everything?**

Yes. Click "Allow always" only when you trust both the server and the specific tool to run unsupervised. The tools come from a remote MCP (Model Context Protocol) server that Anthropic may not have verified, and depending on how the developer built them, they can create, modify or delete data in your connected applications or act on your behalf. Claude's tool approval request is your chance to see what's about to happen, so review each one carefully. Decide tool by tool: trusting a server's lookup tool to run unattended doesn't mean you should do the same for one that deletes records.